**Does the handler acknowledge right away or after the work finishes?**

*I'm used to webhooks that return 200 instantly. Is Anthropic's sample Python handler for self-hosted Claude Managed Agents workers (beta) like that?*

No. It starts the queue-draining coroutine as a task and sends 200 only once that task completes:

```python
task = asyncio.create_task(run_queued_work())
inflight.add(task)
task.add_done_callback(inflight.discard)
try:
    await asyncio.shield(task)
except asyncio.CancelledError:
    return {"status": "shutting down"}, 503
return {"status": "ok"}, 200
```

`run_queued_work()` drains the work queue, and `inflight` is a set of running tasks. The wait goes through `asyncio.shield(task)` because a dropped or timed-out delivery must not cancel the work item. Canceling the work is left to the handler's `shutdown()` function. When the wait raises `asyncio.CancelledError`, the response is 503 with `{"status": "shutting down"}`.